**Expanding collapsed tool results by clicking**

A collapsed tool result in Claude Code's fullscreen rendering (research preview) expands when clicked, showing the tool call and its full output together, and a second click collapses it. Only messages with more to show are clickable. The same click expands the output of a `!` shell command, whether an older truncated result or the live progress row while the command runs (v2.1.257 or later), and a dim `Message from @<sender>` line from a teammate or another agent running in your session.